# The Anthropic Computer Use Demo: An Overview

Computer use lets Claude control a desktop computer through tools. The Anthropic Computer Use Demo, kept in the `computer-use-demo` folder of the GitHub repository anthropics/claude-quickstarts, is meant to help developers get started with this capability. It supplies reference implementations of four pieces:

- build files that create a Docker container with all necessary dependencies;
- a computer use agent loop that reaches Claude through the Claude API, Bedrock or Vertex;
- the Anthropic-defined computer use tools;
- a streamlit app for interacting with the agent loop.

The design is minimal on purpose. The demo is a containerized reference that shows the essential agent loop working against a Linux desktop in Docker, with X11 and VNC. Its README describes the components as "weakly separated." The agent loop runs inside the same container that Claude controls, it serves only one session at a time, and it must be restarted or reset between sessions if necessary.

By default the demo uses Claude Opus 4.8 (`claude-opus-4-8`), which the README calls the latest model. Opus 4.8 runs here with adaptive thinking, meaning that the model decides how much to reason, and a selectable effort level steers that decision. The tool version is a setting as well: every dated version of the Anthropic-defined computer use tools can be chosen in the app's sidebar, which starts on the version matching the selected model.

The README attaches two cautions to all of this. Computer use is a beta feature whose risks are unique and distinct from those of standard API features or chat interfaces, and those risks are heightened when it interacts with the internet. The Beta API that the reference implementation uses is also subject to change.